**Using the last deck as a template in Claude Cowork**

Last quarter's comparison deck can serve as the template for a new competitive comparison in Claude Cowork. Drop the file, for example `comparison-Q1.pptx`, into the working folder, the folder on your machine that you gave Claude access to in the Claude desktop app. Claude then matches that deck's slide structure and tone when it builds the new PowerPoint deck for sales.